**Sometimes Claude hands me a PowerPoint file, and sometimes a deck that opens beside the chat. How do I get the one I want?**

The deck you edit inside Claude is a Claude Slides deck. If you wanted that and received a PowerPoint file, tell Claude: "Make this a Slides deck." Should that not work, check that you can start a deck under Artifacts > Make something new.

For the opposite mix-up, where you wanted a PowerPoint file and got a deck in Claude, there are two fixes. You can ask for "a .pptx" by name, or you can open the deck and use Download, which offers PowerPoint formats.